**Decision guide: does AdvisorWorld Reference Data fit the task?**

Four checks show whether the AdvisorWorld Reference Data plugin, listed in the Claude marketplace at claude.com/marketplace/plugins, suits a given job.

**Check the subject.** The plugin is for looking up and comparing sourced reference data on U.S. state income, estate, and inheritance tax. A question about those state taxes is within its scope. The data carries citations at the level of individual fields and comes with verification receipts.

**Check the kind of answer wanted.** The plugin's tools give reference information. They do not give tax or legal advice, so a task that calls for advice falls outside what they provide.

**Check the setup available.** No account and no API key are required. The seven tools, `get_state_tax_profile`, `get_estate_tax_profile`, `compare_states`, `compare_estate_tax`, `compute_state_tax`, `dataset_info`, and `estate_dataset_info`, are all read-only.

**Check how incomplete data should be handled.** Some tasks depend on telling an absent figure apart from a true zero. The plugin's marketplace listing says that values which are missing, uncited, unverified, pending-final, or not-applicable remain distinct and are "never silently treated as zero." Someone comparing estate tax across two states, for example, would by that account find a not-applicable value kept separate from a missing one, with neither silently counted as zero.